Retained data, transcripts and review files share one Amazon S3 bucket when a customer manages its own Enterprise Frontier Safeguards (EFS) storage. That bucket arrives with a KMS key and seven roles for Anthropic to assume, all in one CloudFormation stack defined by `customer-bucket-setup.yaml`. If your copy contains `o-xxxxxxxxxx` where Anthropic's AWS organization ID should be, it is the reading copy from the documentation and must not be deployed. The deployable file comes from the Claude Console and needs no edits.